**How do I spot Claude Code API responses that were cut short? Most of my events have no status field at all.**

A missing field is normal. On Claude Code v2.1.349 or later, the `claude_code.api_request` OpenTelemetry event carries `request_status` in only two situations. The value is `"cancelled"` if Claude Code stopped reading the response, and `"failed"` if the response stream broke. Otherwise the attribute is absent, so filter for events where `request_status` exists instead of searching for a success value.

Be careful with token totals on these events. When `request_status` is either `"cancelled"` or `"failed"`, the `output_tokens` figure can be an estimate.